**Q: If a swap has just one inflow, I'd guess tres-asc845-swap-reprice-skill skips the proportional split and sets the value directly. True?**

True. This skill in the TRES Finance plugin for Claude Code assigns the new fiat value of a lone inflow (the asset received) straight from the outflow side (the assets surrendered). With one outflow and one inflow, the inflow takes the outflow's fiat value:

```
inflow.newFiatValue = outflow.fiatValue
```

With many outflows and one inflow, the inflow takes the sum of all outflow fiat values:

```
inflow.newFiatValue = sum(outflow.fiatValue for each outflow)
```

The split by token amount is the method the skill uses for parent transactions that have many inflows.